**The deprecated `id` field of Delete project document**

`id` is a string field in the response of Delete project document, the Claude Compliance API endpoint that permanently hard-deletes a project document. The field is deprecated. Code should read `claude_project_document_id` instead, which holds the ID of the deleted project document. Switching loses no information, because `id` always has the same value as `claude_project_document_id`. Both fields appear in the 200 response alongside `type`.